Before approving a new integration, an IT lead at a publishing house likes to read the names of the tools it gives the assistant. The marketing team has asked for the one that reports on email campaigns and builds audience groups.

The Campaign Monitor plugin for Claude lists its tools in the Claude marketplace. These five cover campaigns, auditing and API access:

```
get_campaign_performance
get_campaign_content
get_campaign_screenshot
audit_campaign
call_get_api
```

Four more deal with subscriber lists and segments, which are subsets of subscribers:

```
list_subscriber_lists
get_segmentation_capabilities
preview_segment
create_segment
```

The remaining tools in the plugin carry the prefix `draft_campaign_` and build draft emails. The listing notes that Anthropic does not control which tools developers make available and cannot verify that they won't change.